"Extract tables from PDFs and convert to CSV format for data analysis workflows" is a better description for a Claude skill than "document processing skill." The longer wording has action verbs, specific file types and a clear use case, and it describes a capability and a scenario where the shorter one offers only generic keywords. The description is the field that determines when a skill (custom instructions for Claude) activates. Anthropic gives this comparison, and the advice behind it, in its article on creating Skills dated November 19, 2025.